**The GitLab merge request badge in Claude Code**

The GitLab merge request badge was added to the Claude Code footer and statusline in version 2.1.234, released on August 17, 2026. It shows MR !N with draft, pending or green states. Two conditions apply: the repository must have a GitLab remote, and the glab CLI must be authenticated.